Do images use up the capacity that the Claude API reports to Claude Haiku 4.5? Yes. If a request contains a picture, its tokens are reflected in the usage and remaining numbers the model sees, such as this update after a tool call:

```xml
<system_warning>Token usage: 35000/200000; 165000 remaining</system_warning>
```

These numbers are the context awareness token budgets, which the API injects on its own for Claude Haiku 4.5 and Claude Sonnet 4.5 and for no other model. (Anthropic-operated platforms have retired Sonnet 4.5; retirement on partner-operated platforms follows their own schedules.)